A check function, in the non-normative server SDK guidance of SEP-3415 (MCP Events Extension, created 2026-10-05), is the author's function that looks for changes since a cursor. Authors SHOULD prefer one that queries the upstream directly, over an emit-only event type, when the upstream offers a durable cursor. Examples are Gmail `historyId`, Kubernetes `resourceVersion`, Stripe `/v1/events` and a Kafka offset. The MCP cursor is then the upstream cursor, and poll survives a server restart without gaps.